Coinbase is committed to achieving 99.9999% availability, according to its Senior Engineering Manager Varsha Mahadevan, quoted in Anthropic's case study on the exchange's use of Claude. Mahadevan gave the reason this way: "In our industry, it's essential that customers have uninterrupted access to their funds." The stated aim of the target is near-constant uptime and reliability.